# Decision guide: stored setting or one-session override in Claude Code

Two Claude Code features can be controlled either by a settings key or by a per-session override that outranks the key.

| Feature | Stored key | One-session override |
| :- | :- | :- |
| Screen-reader mode | `axScreenReader` | `--ax-screen-reader` flag, then `CLAUDE_AX_SCREEN_READER` |
| Bash change recording (v2.1.269 or later) | `bashEditDiffEnabled` | `CLAUDE_CODE_BASH_EDIT_DIFF` |

## Screen-reader mode

If you always want flat text without decorative borders or animations, put `"axScreenReader": true` in user settings; the mode stays off while the key is unset. For a single session, reach for the flag or the environment variable. Both beat the key, and the flag beats the variable. Expect the classic renderer whenever the mode is on: the `tui` setting stops having an effect, though attached background sessions continue to render fullscreen.

## Bash change recording

Recording tracks which files in a Git repository changed while a Bash command ran, prints their diff in the terminal afterward, and hands the changed-file list to PostToolUse Bash hooks.

- **Leave the key unset** when the default coverage is enough. Claude Code then records in auto mode and `bypassPermissions` mode when it directs Claude to edit files through Bash.
- **Set `"bashEditDiffEnabled": true` in user settings** to record in every permission mode.
- **Use `CLAUDE_CODE_BASH_EDIT_DIFF`** when one session should behave differently from the stored key.

Whichever route you take, read the list with care. Another program or another Bash call may have changed a listed file while the command was running, so an entry doesn't prove the command edited it.